**Which Files API call fits the job when working with Agent Skills?**

Agent Skills, used through the Claude Messages API, run with the code execution tool and can create Excel, PowerPoint, PDF and Word files. The response reports a `file_id` per created file, and the Files API is the required route to the content. The choices below use the Anthropic Python SDK, with `client = anthropic.Anthropic()`.

**You want the finished document on your machine.** Call `client.files.download(file_id=file_id)` and then `write_to_file` on the result. Pair it with a metadata lookup to save the file under its own name:

```python
file_metadata = client.files.retrieve_metadata(file_id=file_id)
file_content = client.files.download(file_id=file_id)
file_content.write_to_file(file_metadata.filename)
```

**You only need a name or a size.** `retrieve_metadata` answers that alone, since its result includes `filename` and `size_bytes`:

```python
file_info = client.files.retrieve_metadata(file_id=file_id)
print(f"Filename: {file_info.filename}, Size: {file_info.size_bytes} bytes")
```

**You want an overview of all files.** Iterate over `client.files.list()`. Every entry has a `filename` and a `created_at` value:

```python
for file in client.files.list():
    print(f"{file.filename} - {file.created_at}")
```

**A file is no longer wanted.** Remove it by ID:

```python
client.files.delete(file_id=file_id)
```

**The Skill should operate on a file you already have.** Upload it with the Files API first. The Messages request then points to it with a container upload block, which is how input files are provided to Skills.